**Exercise with solution: classify three Claude Platform workspaces**

**Background.** Anthropic's safety process works in two stages. First, automated safety monitoring systems check prompts and responses for misuse; this stage is fully automated, and no person sees the content. Second, a small, specialized team of approved Anthropic reviewers can review what the first stage finds, but only while Anthropic Human Review is on. Access Transparency records a person's view of the data as an `anthropic_access` event.

**Problem.** For each workspace, state whether automated monitoring runs and whether Anthropic's reviewers can look at its findings.

- Workspace A was just created on Anthropic-managed storage, with no workspace policy set and nothing changed.
- Workspace B uses Enterprise Frontier Safeguards (EFS).
- Workspace C is on Legacy Zero Data Retention (ZDR).

**Solution.**

*Workspace A.* Monitoring runs, since it applies to every workspace with Anthropic-managed storage. Anthropic Human Review is on by default for a new workspace of this kind, so the approved reviewers can examine findings. Each view yields an `anthropic_access` event where Access Transparency covers the access.

*Workspace B.* Monitoring runs here as well, because EFS workspaces are included. Anthropic Human Review is always off under EFS, so the second stage doesn't take place at Anthropic. This case shows that having review off leaves the automated stage in place.

*Workspace C.* The automated monitoring systems don't operate on Legacy ZDR workspaces.

**Follow-up.** Workspace A shows no `anthropic_access` events this week. Does that mean its traffic went unchecked? No. Automated checks never create these events, so their absence is consistent with monitoring having run throughout. Access Transparency also doesn't extend to every piece of data in an organization.